Session recap is a Claude Code feature that provides context when a user returns to a session. Version 2.1.110 enabled it for users with telemetry disabled, a group covering Bedrock, Vertex, Foundry and `DISABLE_TELEMETRY`. Those users can opt out through `/config` or with an environment variable:

```
CLAUDE_CODE_ENABLE_AWAY_SUMMARY=0
```